When asked how she wanted her reports delivered, a dog groomer left the format up to whatever suits each job. Now her tax materials are due and she wonders which form they will take. Her stored output preference is "Best for skill", and under that setting the tax-prep skill in Anthropic's small-business plugin uses the visual artifact. That artifact is the cover of the accountant packet rendered as an HTML page in the house style, with the not-tax-advice line first, the estimate as the lead stat tile with its due date, the assumptions table and the accountant checklist. The skill gives its reason for the choice: "this output is a review page for the owner before it goes to the accountant." The groomer reads the page herself first and then passes the packet on.